Ten Claude models let an application change effort mid-conversation without invalidating the messages cache: Claude Opus 5, Claude Opus 5.5, Claude Opus 5.6, Claude Sonnet 5.5, Claude Sonnet 5.6, Claude Fable 5.1, Claude Fable 5.2, Claude Mythos 5.1, Claude Mythos 5.2, and Claude Haiku 5.5 with thinking on. On these, a system message in `messages` with empty content and `output_config: {effort: ...}` sets the new level. The Claude API names this per-message effort, a beta enabled by `mid-conversation-output-config-2026-07-01`.